The principle called "solve, don't defer" applies to Agent Skills on Claude Platform that include executable scripts. It says that a script should handle error conditions on its own instead of deferring them to Claude. This Python function violates the principle:

```python
def process_file(path):
    # Just fail and let Claude figure it out
    return open(path).read()
```

The body has no error handling at all. When the read fails, the function simply fails, and working out what to do is left to Claude.